**Letting Claude reach your own calendar or email from Slack**

Some requests posted in a Slack channel depend on a tool that belongs to the requester, like checking their calendar or looking through their email. If that tool is already added to the requester's claude.ai account, Claude can propose using it to finish the task. Claude Tag calls tools of this kind personal connectors: the name covers whatever a user has connected to their own claude.ai account, as opposed to connectors an admin set up for the whole channel.